**Q: What's the Sales plugin in Cowork actually for?**

The Sales plugin for Claude Cowork covers the deal cycle. It helps you prospect, craft outreach and build deal strategy faster, and it also helps you prep for calls, manage your pipeline and write personalized messaging that moves deals forward. It comes with ready-made skills, which you invoke as slash commands. One is `/call-prep`, and it ships alongside other deal-cycle skills such as `/account-research`. Treat these skills as a starting point: they work as shipped, and you can customize them with your own practices afterward.